# Briefing: Sourcing and Hyperlinks in Initiation Reports

**What governs this.** The "Quality Control Checklist for Initiation Reports" (`assets/quality-checklist.md`) belongs to the initiating-coverage skill in the equity-research vertical plugin of Anthropic's GitHub repository anthropics/financial-services. Claude is to confirm all of its items before handing over a report. The checklist flags citations as critical and hyperlinks as mandatory.

**Attribution.** Each figure names a specific document and its date, and each table gives a specific source with a document reference. Key statistics in running text get footnotes. Writing only "Company data" fails the check.

**Placement.** A figure's source line goes below it as "Source: [Specific sources with dates]". Its caption goes above as "Figure X - [Company] [Descriptive Title]", with numbering that skips nothing. Tables have a source line at the bottom and a shaded header row.

**Links.** Every URL is a clickable hyperlink, and no raw URL is displayed anywhere. Destinations depend on the material (IR stands for investor relations):

- SEC filings go to the EDGAR viewer.
- Earnings transcripts go to Seeking Alpha or company IR.
- Press releases go to the company IR page.
- Presentations go to PDF URLs.
- Industry reports are linked if they are publicly available.

Subscription data, such as Bloomberg or FactSet, is marked "(subscription required)". To confirm that links work, 3-5 samples are tested with Ctrl+Click.

**Closing page.** The report ends with "Data Sources & References", a list of all sources grouped by category (SEC Filings, Earnings Transcripts and so on). Every entry is dated and, where applicable, hyperlinked.